A car-sharing service charts how often members disconnect an individual integration. The chart spikes whenever whole accounts are closed, even though nobody pressed a disconnect button.

The cause is how Claude Managed Agents (beta) reports vault changes through webhooks. A vault is the collection of credentials for one end user, and events on a vault fan out to its contents. Archiving a vault emits `vault.archived` plus a `vault_credential.archived` event for each credential in it. Deleting a vault emits `vault.deleted` plus a `vault_credential.deleted` event per credential.

So a credential-level archived or deleted event has two possible origins: a direct action on that credential, or an action on its vault. A member with three stored credentials whose vault is deleted produces three `vault_credential.deleted` events alongside `vault.deleted`. The chart's handler should subscribe to the vault events too and account for those closures separately.